**We run quite a few workspaces in the Claude Console. Is there one place to see which of them qualify for our Anthropic program and why some don't?**

Yes, the program's own page shows this. As an organization Admin, go to Organization settings > Programs and select the program to open it. The Workspaces table on that page lists the status of each workspace. When a workspace is marked with an issue, it does not yet meet one of the program's requirements. Hover over the issue to see which requirement is unmet. This matters because a program applies only to API traffic from workspaces that meet its requirements.